A drawing whose revision disagrees with the ERP item master halts a supplier request for quote outright. So does ITAR or export-controlled technical data, and that block takes effect before assembly of the package, not merely before sending. These two blocking conditions are labelled "HARD STOP" in the quick start of `supplier-quote-request`, a skill in the Claude for Manufacturing plugin.